Samir leads a small team building browser automation for an insurance broker. He wants to adjust the settings of one browser action without touching the rest, and he is looking for where such single-tool adjustments are defined.

The Claude platform's beta Messages API defines a config override object for individual browser tools. Three of them pair up as follows: `BetaBrowserCloseTabConfig` holds the config overrides for `close_tab`, `BetaBrowserDoubleClickConfig` holds those for `double_click`, and `BetaBrowserFileUploadConfig` holds those for `file_upload`.

These three names follow one pattern: `BetaBrowser`, then the tool's name, then `Config`. They are separate types from the tools' inputs, such as `BetaBrowserFileUploadInput`, which describe a single action. If Samir's change concerns uploads, the object to look up in the API reference is `BetaBrowserFileUploadConfig`.